**Q: Total beginner here. When the Claude Academy small business course says "Description," does it mean writing a blurb about my company?**

Not quite. In Claude Academy's AI Fluency for Small Businesses course, Description is the skill of communicating your vision so the model can act on it. The short version is to tell the AI what good looks like. You do that through prompting that is clear, specific and well structured, translating the idea in your head into terms the model can work with.

Explaining what your company does is part of a good research prompt, but it is only one piece. The prompt should also state what you are trying to accomplish and what you specifically need to know.